**Q: I noticed `python3 -c` mentioned in a skill for math teachers, which surprised me. Why does k12-check-for-understanding have Claude run code when it checks the wrong-answer options?**

It is the opening move of Gate B, the step that confirms each distractor (intended wrong choice) is really produced by the error it targets. The skill, in Anthropic's anthropics/k12-teacher-skills repository, tells Claude first to compute the actual quantities in the stem, or question text. That means the numbers as written rather than what was intended: first differences, ratios column by column, totals and plotted coordinates. A few lines of `python3 -c` print the property that the author was not looking for. The skill's reason is that a stem usually carries the property it was chosen for and one it wasn't.